For a quick look at a workspace's rate limits from a shell, set `WORKSPACE_ID` and `ANTHROPIC_API_KEY` and run:

```bash
curl https://api.anthropic.com/v1/organizations/workspaces/$WORKSPACE_ID/rate_limits \
    -H 'anthropic-version: 2026-10-21' \
    -H "Authorization: Bearer $ANTHROPIC_API_KEY"
```

The `anthropic-version` header may be dropped, since this endpoint treats it as optional. With no query parameters, the result covers only workspace-level overrides. The request is the Claude API's beta List Workspace Rate Limits operation.